To keep members of a console-managed organization from logging in to Claude for Microsoft 365 with a personal plan or an unapproved organization, an admin needs a proxy that performs TLS inspection and a list of allowed organizations. That list has to carry the organization's ID, found on the Connection page as the "Value" under "Desktop sign-in". Protection stops at the proxy's edge: a phone, a home network, or anything else that bypasses the proxy can still be used to authorize. The feature is called tenant restrictions.